The Scientific Problem Selection skill is provided to a Team or Enterprise organization in Claude.ai by an Organization Owner. The owner downloads the ZIP for the scientific-problem-selection skill, opens the organization's skills and plugins, selects the add button at the top, and uploads the skill zip file. In Organization settings, the switches for skills and code execution must both be turned on.